**Q: How do I get a list of all the project tag keys my organization has set up? And what order do they come back in?**

Call the List Project Tag Keys endpoint of the Claude Admin API: `GET /v1/organizations/apps/project_tag_keys`. A tag key is the name that appears in a project's `tags`, and this endpoint returns your organization's keys newest first, so the most recently created ones lead the list. The Admin API for project tags is in beta for eligible Claude Enterprise organizations. Each request needs an organization-level Admin API key with the `read:project_tags` scope and the header `anthropic-beta: ce-project-tags-2026-10-09`. Results are paginated, with 20 keys per page by default, and archived keys are left out unless you ask for them with `include_archived`.